Ingrid, a platform engineer, has been asked to turn her team's scattered Claude Code commands, agents, and skills into one shareable package by Friday. She learns best from finished work, so she wants the names of specific projects to read before she arranges her own files.

Two good starting points are `feature-dev` and `code-review`. Both are Anthropic plugins in the `claude-plugins-official` repository on GitHub, found under https://github.com/anthropics/claude-plugins-official/tree/main/plugins, and both are complete worked examples of how to lay out a Claude Code plugin, which is a directory of components plus a `plugin.json` manifest that names it.

Having read through `feature-dev` and `code-review`, Ingrid builds hers from the project root:

```bash
mkdir -p my-plugin/.claude-plugin
cp -r .claude/skills my-plugin/
```

She adds `my-plugin/.claude-plugin/plugin.json`, copies `.claude/agents` and `.claude/commands` the same way, and tests the result with `claude --plugin-dir ./my-plugin`.